# A four-day study plan for building a browser driver

This plan is for a Python or TypeScript developer new to Claude's browser use tool, the `browser_toolset_20260801` toolset whose calls run in a browser that your application controls.

**Day 1: learn the division of labor.** Both the Python and TypeScript SDKs have a browser toolset class, currently in beta. With the SDK toolsets for browser and computer use, the SDK runs the loop and the checks you configure. You provide the driver, the code that operates the browser. It can be a partner's driver or one you write in either language.

**Day 2: read a small driver.** Open the `browser-toolset` directory in the `anthropics/claude-quickstarts` repository on GitHub. It contains a minimal driver in Python and TypeScript that controls Chromium through the Chrome DevTools Protocol. Treat it as reading material, since it isn't production code.

**Day 3: study the limits.** Three general agent limitations carry over from the computer use tool: latency, vision accuracy and prompt-injection risk. The last one matters because everything a webpage supplies is untrusted input, and Claude's actions can have real effects.

**Day 4: borrow the computer use guidance.** What Anthropic recommends for the computer use tool holds for browser executors too. Work through three topics:

1. Optimizing model performance with prompting.
2. Managing screenshot history.
3. Implementation best practices: action delays, action validation and logging.

Finish by listing the tasks you plan to automate. Any task that leaves the browser and needs control of a full desktop belongs to the computer use tool itself.